**Q: Why is my `canUseTool` callback still firing when my Claude Agent SDK session is in `bypassPermissions` mode? I thought nothing needed approval there.**

Some calls still fall through to `canUseTool`, your approval callback, even in the `bypassPermissions` permission mode:

- Connector tools your organization set to `ask`
- Tools that require user interaction, such as `AskUserQuestion`
- Removals that Claude Code recognizes as targeting a critical path, such as `rm -rf ~`
- Bash commands flagged `Dangerous rm operation not ruled out`
- Outside a cloud session, calls to custom tools your application marks `always_ask`

The critical-path item has gaps. The check can miss some commands, its prompt can be turned off, and under the sandbox's auto-allow mode some removals in inline scripts run without reaching the callback.